**We're winding down a subsidiary and deleting its organization. Does its Access Transparency history disappear along with it?**

Its transparency log does not. Anthropic keeps that log (a beta feature) after an organization is deleted, never deletes entries from it, and sets no expiry, because removing entries is the change the log exists to detect. The log's entry bundles hold each event's leaf fields, the serialized event fields committed to the log, so those fields last as long as the log does.

You cannot remove them yourself: the endpoints are read-only, with no way to delete or amend an entry.

The Compliance API's Activity Feed works differently. Access Transparency events there follow the feed's retention, and activities are retained for 6 years.